Called into a meeting halfway through proving his nonprofit's domain ownership to Claude, Dele closed the browser tab. He had meant to send the code to the volunteer who manages DNS, and now it is nowhere on the settings page.

The code is the TXT record value used in domain verification for single sign-on (SSO), available on Claude Team plans, Enterprise plans and Console organizations. It should be saved before leaving the setup screen, because the admin console doesn't display it again once the domain shows as Pending.

The way to recover is to remove the domain and re-add it, which generates a new value. This time Dele copies the full string with the copy button and stores it before leaving the screen. The new value is the one the volunteer must publish.